An unconditional update is what Claude Managed Agents performs when `POST /v1/agents/{id}` arrives with no `version` field. If another update runs concurrently, the most recent one silently replaces the other, and neither caller receives an error. This mode fits a hand-rolled sync loop that owns the agent, for instance a CI script that calls `agents.update()` to push agent definitions checked into a repository.

```json
{"system": "You review pull requests."}
```

The body above names no expected version, so nothing blocks it on concurrency grounds.